**Q: I'm new to Zapier. To get Zapier for Home Services set up, I assume I have to connect all my lead sources at once, Yelp and Angi and the rest?**

No, the setup component connects just one lead source. The Zapier for Home Services plugin in the Claude marketplace has a component named `home-services-setup`, which sets up Zapier for a plumbing, HVAC, roofing, electrical, cleaning or landscaping business. According to the plugin's listing, it does so by connecting Jobber, Housecall Pro, ServiceTitan or JobNimbus, plus one lead source. The lead sources that the plugin works with are Yelp, Angi, Thumbtack, CallRail and Facebook Lead Ads.